**Decision guide: which Claude Tag capability fits a metric need**

Claude Tag, added to a team channel as @Claude, can handle metrics in several ways. Match the situation to the request.

**The team counts a metric differently, and the rule should last.** Ask Claude to remember the correction for the channel. It is then saved in channel memory. A typical case is the rule that reactivated accounts should not count as signups. A reply in the thread gets the current chart redrawn, and the request to remember is what to add when the correction should apply from now on.

**The team looks at the same number regularly.** Set up a routine, which is work that Claude runs on a schedule. With the data warehouse connected, Claude can run the query and post the chart every morning, or post a number that the team checks every week.

**You are about to add a routine.** First ask Claude which routines are set up in the channel. It lists them on request, and you should check that list before creating another.

**A scheduled post is no longer wanted.** Name the routine and ask Claude to stop it.

**No data warehouse is connected.** A chart is still possible when the figures have been posted in the channel. Claude can chart numbers that people shared there, for example the request volume in a triage channel.

| Need | Request |
|---|---|
| Lasting counting rule | Remember it for the channel |
| Recurring number | Create a routine |
| View scheduled work | Ask for the channel's routines |
| End scheduled work | Stop the routine by name |
| No warehouse | Chart numbers posted in the channel |